How many paging adapters does a Claude connector need? A developer at a business-intelligence vendor has to put a number in the design estimate before coding begins.

The Compliance API uses two pagination schemes, so the answer is two adapters plus one case with no paging.

- **Cursors** serve activities, chats, and chat messages. Requests send `after_id` or `before_id`, and responses return `first_id` and `last_id`.
- **Page tokens** serve organizations, projects, project attachments, users, roles, role permissions, groups, group members, local and remote sessions, and session messages. Requests send `page`, and responses return `next_page`.
- **Files** use neither scheme, because each file is retrieved individually by ID.

Both schemes return `has_more` as the stop signal. The exception is the local and remote session endpoints, which omit it; there the connector stops when `next_page` is `null`.